# How authentication shapes Claude Code's feature set

What Claude Code can do depends first on how it authenticates. A user can sign in with a claude.ai account, authenticate through the Anthropic Console, or go through a cloud provider such as Amazon Bedrock or Microsoft Foundry.

The subscription plans (Pro, Max, Ultra, Team and Enterprise) decide feature availability only for the claude.ai sign-in. A session that uses a cloud provider or an Anthropic Console API key is not governed by the plan comparison. Enterprise has a further condition: where an organization has the HIPAA configuration applied, some plan features are turned off.

The Anthropic Console route loses every feature that requires a Claude subscription. It keeps all of the CLI capabilities that vary from provider to provider, with one exception: fast mode with Claude Opus 5 needs provisioned access. The Desktop app is only partly supported on this route, through Claude Desktop on 3P with the Claude API.

Some abilities belong to the model and not to Claude Code. Vision, PDF input and extended thinking fall in this group, and any provider that offers a model also delivers these capabilities of that model. For them, the thing to check is whether the provider has the model.

Prompt caching is nearly as uniform. Claude Code caches prompts the same way on most providers. Amazon Bedrock is the exception, because caching support there varies by model, so a Bedrock user has to check the particular model they run.